User management, in the context of administering a Claude Enterprise organization from code, means managing that organization's members and groups. The work is carried out with the Admin API. A Claude Enterprise organization is one whose people use Claude apps such as claude.ai. Groups connect members to custom roles, and they belong to the parent organization, which holds a company's linked organizations.